Kwame maintains an open-source JavaScript library. Claude fixed a bug in a Cowork task on his computer, but `git push` failed, and the attempt to publish printed `403 Package registry is download-only`.

In a Cowork task, `github.com`, `registry.npmjs.org`, `registry.yarnpkg.com` and `crates.io` are download-only: uploads are blocked. The block doesn't apply when **Which sites to allow** is **Any website**, when an organization's **Domain allowlist** is **All domains**, or when an organization deploys Claude Desktop with its own model provider. None of those cases is Kwame's.

He finishes the release from his own machine:

1. He asks Claude to make the changes in a folder that he connected to the task.
2. He opens a terminal on his own computer and goes to that folder.
3. He reviews the changes.
4. He commits and pushes them, or runs the publish command, himself.